Oskar wants to reproduce one keep-alive request from his terminal so he can see the raw exchange for a job on his own sandbox server. He has an API key but isn't sure what to put in the request body. On the Claude API, the Record Heartbeat call for a self-hosted environment work item is a POST with no body, and it carries the Managed Agents beta header:

```bash
curl https://api.anthropic.com/v1/environments/$ENVIRONMENT_ID/work/$WORK_ID/heartbeat \
    -X POST \
    -H 'Content-Length: 0' \
    -H 'anthropic-version: 2026-10-21' \
    -H 'anthropic-beta: managed-agents-2026-04-01' \
    -H "Authorization: Bearer $ANTHROPIC_API_KEY"
```

He fills in the environment and work item IDs, and the key travels as a bearer token. The heartbeat maintains the lease on that work item. In regular operation no manual call is required, since the pre-built environment worker in the SDKs and CLI invokes the endpoint automatically.